The Job Post Structure Guide, a reference file in the job-post-builder skill of Anthropic's Small Business plugin, recommends seven sections for a job post, in this order:

1. Opening Hook
2. About the Company
3. About the Role
4. What You'll Do
5. What We're Looking For
6. Compensation + Benefits
7. How to Apply

The sixth is conditional: it appears only if compensation has been provided.